**Prices that cannot buy the quantity**

A quoted price is of no use for an order smaller than the supplier's minimum. Anthropic's claude-for-manufacturing plugin checks for this at two points. During bid comparison, `supplier-quote-request` flags any quantity break that falls under the minimum. During quoting, `quote-build` flags the outside-processing line if the quote's quantity falls under it. Both checks are specified in the supplier-bid contract and read the bid's `moq` field, its minimum order quantity.